**Why spend can read $0.12 on a $0.10 cap**

A Claude Managed Agents session capped at $0.10 can pause with $0.12 recorded, and that small overshoot is expected. The platform checks the session budget only in the gaps between model requests, so a request that pushes the total over the limit runs to completion before the pause takes effect. Anyone sizing a budget under the `managed-agents-2026-04-01` beta should allow for one extra request's cost, since `list_cost` may land just past `max_list_cost`.